Because AI improvements directly impact student outcomes, having Claude's latest capabilities on day one is invaluable in education, in the view of David James Clarke IV. He said his company gets that access through Amazon Bedrock, where it can move to newly launched Claude models with zero downtime. Clarke is the CEO of Praxis AI, which uses Claude to create virtual teaching assistants known as professor digital twins.